An administrator who wants claude.ai connectors off in the Claude desktop app's local and SSH Claude Code sessions has two conditions to meet. The value must arrive through managed settings that reach the session, since the setting applies only from there, and the app must be Claude Desktop v6.6395.0 or newer. Expect certain no-sign-in connectors added by Anthropic, such as Claude Docs, to keep working regardless. The managed setting to use is `disableClaudeAiConnectors`, set to `true`.